### Full example wanted: cloud environment with limited networking

*I'm lost in the nesting. Could someone post one complete Go call that creates a Claude Managed Agents cloud environment with restricted network access?*

Here it is, using the beta namespace of the Anthropic Go SDK:

```go
environment, err := client.Beta.Environments.New(ctx, anthropic.BetaEnvironmentNewParams{
    Name: "my-dev-env",
    Config: anthropic.BetaEnvironmentNewParamsConfigUnion{
        OfCloud: &anthropic.BetaCloudConfigParams{
            Networking: anthropic.BetaCloudConfigParamsNetworkingUnion{
                OfLimited: &anthropic.BetaLimitedNetworkParams{
                    AllowPackageManagers: anthropic.Bool(true),
                    AllowMCPServers:      anthropic.Bool(true),
                },
            },
        },
    },
})
if err != nil {
    panic(err)
}
```

Read it from the outside in. `Config` is a union, and `OfCloud` selects a cloud environment. Inside that, `Networking` is a second union, and `OfLimited` selects limited networking. The two innermost fields allow package managers and MCP servers. Both `OfCloud` and `OfLimited` take pointers, hence the `&`.